A yoga studio manager issued several class refunds through PayPal this month and wants only the real gaps reported when the books are matched against QuickBooks. The month-end-prep skill in Anthropic's small-business plugin gives Claude three steps for this. First, separate inflows (positive amounts) from outflows (negative amounts) before reconciling. Second, match negative payment processor amounts against QuickBooks credit memos or refund transactions, not against deposits. Third, flag an unmatched negative only if no credit memo exists in QuickBooks.

These steps exist because a PayPal refund appears as a negative transaction in the settlement report, and treating it as an unmatched outflow would flag a legitimate refund as a problem. For the studio, a refund with a credit memo behind it raises no flag, while an unmatched negative amount with no credit memo does.